**Questions and answers about Canopy's specification**

Canopy is the project management app that a coding agent is told to build in `prompts/canopy/BUILD_PLAN.md`, part of Anthropic's riv2025-long-horizon-coding-agent-demo repository. The repository was made for the AWS re:Invent 2025 demo and has since been archived.

**Can an issue jump straight from To Do to Done?**
By default it can. The build plan lets any status transition to any other, so an issue could also move from Done back to In Review.

**When is an issue resolved?**
Canopy groups statuses into three categories (To Do, In Progress and Done), and an issue is treated as resolved when its status falls in the Done category. An issue in In Review is not resolved, because that status belongs to In Progress.

**What else depends on categories?**
Sprint completion looks at the Done category, and reports calculate from status categories.

**Which products shape the design?**
JIRA is the functional inspiration, for its workflows and information density. The visual model is Linear's clean, modern aesthetic, while Notion contributes a keyboard-first approach to interaction. GitHub Projects is cited for its simplicity as a way to manage complexity, and Figma's collaboration feel informs the team features. Color comes from forest and nature palettes.

**Is there anything the agent should not do visually?**
The plan names three things to steer clear of. Purple gradients are one, "generic rounded everything" is another, and the third is anything with an "AI app" look.